A morning brief that learns from the user's replies, a weekly digest and an inbox watch that flags urgent requests are the examples Anthropic chose to show Claude running recurring work on a schedule. Each is demonstrated live, and none of the data used in them is real: all of it is fictional. These demos belong to "Scheduled tasks: hand Claude the work you repeat every week", the webinar that Anthropic scheduled with Andela for Dec 22, 2026.